An unreachable CRM does not stop an estate and tax brief from being written. After a `NOT CONNECTED` return, the Since We Last Met recap holds the sentence "This is where I'd pull [household]'s last meeting notes and action items from [system], but it isn't connected in this session," marked "— pending [system]", while the estate plan, tax and account reads of Steps 2–4 go ahead. Notes or a summary the advisor already supplied replace the placeholder as the basis of the recap. Anthropic's `estate-and-tax-brief` skill, in the Claude for Financial Advisors plugin, calls this its Connector Placeholder Convention.